**Decision guide: spending a budget too small for the whole Claude latency search**

This guide applies when a measured latency search, a staged comparison of speed changes to a Claude API workload on an eval, costs more than the approved budget. A configuration is one choice of model, effort and thinking; the baseline is the current setup.

**What is protected?** Set aside one fresh full pass for the final re-run, and two rounds in which each kept change is removed once. Trim the plan before touching this reserve.

**What gets the remaining money?** Go down this list and stop where funds end:

1. The single-request, log and count routes, starting with caching.
2. The quick first pass over the model configurations.
3. The first full pass for configurations still in.
4. Their later passes.
5. Changes measured alone on the eval, ordered by expected saving.
6. Combinations of changes.

**How can each run be made cheaper?** Begin with whatever lowers the price of later runs. Where input tokens make up most of a run's cost, that is caching. Next, use a smaller slice of tasks. The baseline running side by side with the candidates stays in every pass, whatever the budget.

**The quick pass can't fit every configuration. Which wait?** Defer those whose measured cost and seconds per task are highest. List price is never the test. Keep every model in at its default settings so that none disappears entirely.

**No final re-run is reachable. Now what?** Say so before starting. Report directions and rough sizes, separate the solid findings from the hints, and give the cost of settling each.